**Q: I started a Claude Code session in a terminal on our remote server using Amazon Bedrock. I'd love to pick it up in the Claude Desktop app instead of the terminal. Possible?**

Yes, on a third-party (3P) deployment. Claude Desktop v6.28899.6 (2026-11-20) added the `/resume` command in a new SSH session on Amazon Bedrock, so that you could continue a Bedrock-only Claude Code terminal session from the host. Open a new SSH session to that server in Code, then run:

```
/resume
```

Two details apply. The feature covered terminal sessions that were Bedrock-only, and the resumed session was copied to your local computer, the one running Claude Desktop.